Two separate keys are involved if you encrypt workspace data yourself with the beta Enterprise Frontier Safeguards on Claude Models on Google Cloud (Anthropic managed). One belongs to the storage bucket and is made along with it. The other must be a different key, created in Google Cloud KMS, registered with Anthropic under **Encryption keys**, and then chosen under **Encryption key** when turning on the feature for a workspace. Review its limitations before saving or creating the workspace, since the attachment can't be undone. This second key is the customer-managed key.